**Writing values for the Enterprise Admin Console**

The Enterprise Admin Console, the browser-based editor for the configuration of Claude Desktop on third-party (3P), accepts values in three ways. An administrator can enter each value in its field, import a configuration file, or use the Admin API. The Admin API route replaces the whole configuration, which is sent as one nested JSON document.